**A teammate said Claude Code Desktop disables iCloud and push notifications in simulators. Why would it do that, and will my app break?**

The reason is memory. When Claude Code Desktop boots an iPhone or iPad simulator, it can turn off unused iOS services such as iCloud and push notifications. Most of these services turn on automatically when an installed app needs them. "Most" is not all, so if your app needs a service that is still off, turn it on from **Device > iOS services** in the iOS Simulator pane. This behavior requires Claude Desktop v19.28495.0 or later, and the pane is in public beta on macOS.